**How many people did Audience Strategies interview for its electronic music report, and where did Claude come in?**

About 25, according to Rufy Ghazi, Music Research Lead at Audience Strategies and a DJ with a decade of industry experience. Speaking about the "State of Electronic Music" report, Ghazi said, "We interviewed about 25 people, and extracting the right insights from all those transcripts simply wasn't possible without Claude." Anthropic's case study adds that Claude's processing and synthesis of hundreds of thousands of words let the team include more diverse voices than ever, particularly from underrepresented communities and emerging scenes.